**Q: I've just started using Anthropic's small-business plugin. If I ask something quick, will I get a whole HTML page back? And when there is a page, do I lose the chat answer?**

Neither should happen under the plugin's artifact style guide. It tells skills to build an artifact (an HTML page) only when the owner will refer back to the output, print it, hand it to someone else or paste from it. A dashboard, call sheet, checklist or set of recommendations with text to copy qualifies. A single number or one-line answer does not, and the chat reply is the deliverable. When a page is built, it is additive, never a replacement: you still get the short answer in chat, and the page holds the full picture.